**Q: I watched someone fold sections of an API response open and shut right in their terminal with `ant`. What was that, and how do I drive it?**

That was the interactive explorer, a fold-and-search terminal interface built into `ant`, the Claude API's CLI. It's meant for looking through large responses. The controls are few:

- Arrow keys expand and collapse nodes.
- `/` starts a search.
- `q` exits.

You may not need to ask for it at all, because list and retrieve commands open the explorer by default whenever they're connected to a terminal. To request it by name, use `--format explore`:

```bash
ant models list --format explore
```

When a list or retrieve command is piped, its default is indented JSON, so the explorer won't appear there on its own.